**Required headers on Claude Managed Agents endpoints**

`anthropic-version` is a header that every Claude Managed Agents API endpoint requires, with a value such as `2026-10-21`. An API key has to accompany it, and two placements are accepted: the `x-api-key` header, or `Authorization: Bearer <key>`. Bearer is the form used by the SDK releases that send `anthropic-version: 2026-10-21`. Managed Agents is in beta, so its endpoints also need an `anthropic-beta` header.

```
anthropic-version: 2026-10-21
x-api-key: <key>
anthropic-beta: managed-agents-2026-04-01
```